Share audio has two dedicated classes in the Zoom Video SDK for Windows: a source, `IZoomVideoSDKShareAudioSource`, and a sender, `IZoomVideoSDKShareAudioSender`. Sending raw share data is the job of `IZoomVideoSDKShareSender`, raw video data goes through `IZoomVideoSDKVideoSender`, and raw audio data goes through `IZoomVideoSDKAudioSender`. In the Windows API reference of the partner-built Zoom plugin (anthropics/knowledge-work-plugins), these five make up the SDK's sender classes.